**I assumed AI Capabilities and Limitations on Claude Academy was a survey of every kind of artificial intelligence. Is that what "AI" means there?**

The scope is narrower than that. In Claude Academy's AI Capabilities and Limitations course, "AI" means generative AI specifically. The course draws that line early: after the introductory lesson, it turns to how generative AI differs from other forms of AI, and only then moves on to the four core properties, which are Next Token Prediction, knowledge, working memory, and steerability.

Read the course's claims with that scope in mind. When it describes the four properties, it is describing generative AI.